`SKILL.md` is the file that defines a skill in Claude Code. Placed in a folder under `.claude/skills/`, it becomes a reusable prompt that you run as a slash command by typing `/name`, where the name matches the folder. The location follows this pattern:

```
.claude/skills/<name>/SKILL.md
```

A skill named standup, for example, runs when you type `/standup`.